**What is the `oc-status/` folder in the litigation-legal plugin for?**

It holds the output of the `/litigation-legal:oc-status` command. That command belongs to the Litigation Counsel Plugin (`litigation-legal`) in Anthropic's claude-for-legal GitHub repository, and it drafts weekly status-request emails to outside counsel, abbreviated OC. The plugin is built for in-house counsel who own many matters at once, most of which are run by outside firms, so these drafts are addressed to the firms handling the matters. The `oc-status/` folder is where the drafted emails are written. As with every output of the plugin, they are drafts for attorney review.